A Model Context Protocol (MCP) client or server that complied with the specification before request payloads were moved into named schemas still complies afterward, without modification. The reason is that the messages on the wire kept exactly the same JSON format, and only the way the specification document is organized was reworked. This deliberately non-breaking refactoring is SEP-1319, created on 2025-08-08 and now at Final status.